**Briefing: the deprecation of anthropics/claude-plugins-community**

*What the repository holds.* The GitHub repository anthropics/claude-plugins-community contains community-contributed plugins for two Anthropic products, Claude Cowork and Claude Code.

*Current status.* A warning at the top of its README opens with the words "This repository is deprecated." It goes on to say that the repository will be archived and then deleted.

*What users are asked to do.* The warning sends people looking for plugins to claude.ai/plugins instead. It also addresses anyone who already installed something from this marketplace: those plugins may stop loading, so they should be installed again from claude.ai/plugins.

*How the repository works.* It is a read-only mirror of the community plugin marketplace, meaning that it reflects a list maintained elsewhere. The list of community plugins available to install is the file `.claude-plugin/marketplace.json`, which is synced nightly from Anthropic's internal review pipeline.

*Related repositories.* The README points to two other repositories in the same GitHub organization:

- anthropics/claude-plugins-official holds Anthropic-maintained plugins.
- anthropics/knowledge-work-plugins holds role-specific knowledge-work plugins.

These two appear in the README as related links. The place that the deprecation warning names for finding plugins, and for reinstalling community plugins that came from the deprecated marketplace, is claude.ai/plugins.